A year-over-year change of -1.1% looks minor, yet in the estimates table of the earnings preview it is shown in red every time. Nothing but the sign decides the color: a minus earns `class="neg"` and red, a plus earns `class="pos"` and green, and a zero or N/A entry takes `class="neutral"`. Judgment about whether a move matters is not allowed to change the class. The earnings-preview-single skill in the S&P Global plugin imposes this mechanical rule on its page 2 table.